**Q: First time wiring up code execution with the Anthropic Python SDK. What beta flag goes on the request?**

None. The code execution tool is stable, and its three current versions, `code_execution_20250825`, `code_execution_20260120` and `code_execution_20260521`, all work with no `anthropic-beta` header. A plain Messages call is enough:

```python
client = anthropic.Anthropic()

response = client.messages.create(
    model="claude-opus-5-6",
    max_tokens=4096,
    messages=[{"role": "user", "content": "Use the code execution tool to sum the squares of 1 to 50"}],
    tools=[{"type": "code_execution_20250825", "name": "code_execution"}],
)
```

If you come across existing code that still sends one of the legacy code execution beta headers, it isn't broken. Those headers continue to be valid opt-ins, but new code using the current versions doesn't need them.